**Q: How do I check my changes for style and type errors in anthropic-sdk-ruby, and can it fix things for me?**

Two scripts in the Anthropic SDK for Ruby repository cover this. To lint and typecheck, run:

```bash
$ ./scripts/lint
```

It runs the linters and type checkers from a separate bundle, defined by `lint/Gemfile` and `lint/Gemfile.lock`, and it installs that bundle's gems if they are missing. The script works on the Ruby version named in the `.ruby-version` file, which is the oldest Ruby the library supports.

For automatic fixes, use the second script, which formats and fixes all lint issues from that same bundle:

```bash
$ ./scripts/format
```